**How can I tell which of our AWS accounts already have ZDR on Amazon Bedrock?**

*I assumed none did, since we haven't set anything up.*

That assumption may be wrong: AWS might have turned on zero data retention (ZDR) for some of your accounts already. Ask your Anthropic account team which ones have it. The answer matters because on Amazon Bedrock ZDR applies to a whole AWS account, and you set it up separately for each account that serves your end customers. The terms are a separate question. If you already accepted the version that Anthropic's Verification Portal shows, there's no need to accept it again.